Each of four threats to a request through a Claude Enterprise MCP tunnel has its own defense. A client with no valid token trying to receive the tunnel's requests is stopped by the tunnel client's outbound TLS connection, which a connect token authenticates. An intermediate network or system trying to read or alter MCP payloads is stopped by the TLS session between Anthropic and the organization's proxy. Traffic that reaches an MCP server and tries to use tools without authorization meets OAuth sign-in on that server. Internet callers are stopped by Anthropic's restriction on tunnel access.